An analyst at a nonprofit is scripting a monthly summary of the Slack channels where Claude is set up. Her loop stops when a page looks shorter than she expected, and she is not sure that this is a sound test.

The response has a direct signal. The beta Claude Tag List Slack Channels endpoint of the Claude API (`GET /v1/organizations/claude_tag/slack_channels`) returns two top-level fields. The first, `data`, is an array of `BetaClaudeTagSlackChannel` objects for the current page, ordered newest first. The second, `next_page`, is either a cursor string for the following page or null on the last page. Her loop should append `data` to the results, stop when `next_page` is null, and otherwise send that string as the `page` parameter with the same `include_inherited` value.